Amara inherited a bookstore's assistant from a colleague who left no notes. She is not sure which folder holds it, and she wants any description of it backed by evidence she can open herself.

Step 1 of `/review-commerce-agent`, in the commerce-builder Claude Code plugin, handles both concerns. The agent is the path the user gave; without one, it is the code that builds the model request. The reference it will later be compared with, `anthropics/commerce-agents`, is the current repo when `shopping-agent/core/shopping_agent/backend.py` exists, and otherwise a clone.

The command tells Claude to fill in one line for each row of the map, such as Loop, Tools or Sessions, with the file and line that shows it. Comparing is left for Step 3. Claude presents the map in chat before going on, so Amara can check each citation against the code.